**Reply to a colleague: "Why can't I select the EFS card on our production workspace?"**

Hi Tomas,

The badge you're seeing is expected. Our organization has a Legacy Zero Data Retention (ZDR) arrangement, and on Claude Platform on AWS the Claude Console marks the **Enterprise Frontier Safeguards** card **Ineligible** for any existing workspace on **Legacy ZDR**. Whenever that badge shows up, its tooltip tells you the cause and the next move. Had the card been missing entirely, we'd have needed to contact our Anthropic account team instead.

For us, Enterprise Frontier Safeguards (EFS, still in beta) requires a new workspace, with the card selected while we create it. Production traffic stays on the current workspaces until we finish checking the setup.

You also asked whether the new workspace can take real traffic right after saving. It can't, and our ZDR arrangement doesn't change that. Sealed Safety Data, meaning the prompts, responses and model reasoning encrypted in Anthropic's format, might be sent to Anthropic-managed storage until our bucket selection takes effect. So we send test requests containing nothing sensitive, watch the bucket for the first new object under `slab/` or `safeguards-data/slab/`, and then let 10 more minutes pass. If we pick a bucket that another workspace already writes to, new objects prove nothing, and we'd ask the account team before sending real traffic.

Before even the test requests, look at the **Compliance API** toggle on the Console's Compliance page. Requests made while it's off might lack a Transcript, and turning it on later may not bring one back. Anthropic also refuses to save the EFS settings with it off, since Access Transparency can't be enabled without it. Leave it on from then on.

Dana